The MCP tunnels page in the Claude Console, at `platform.claude.com/workspaces/default/resources/mcp-tunnels`, is where tunnels are created. An MCP tunnel (a Claude Platform research preview) lets Claude call a private MCP server. On that page a developer selects a workspace in the sidebar's workspace picker, clicks **New tunnel** and enters a name. The workspace choice matters because each tunnel belongs to one workspace.